The end-of-sequence token is a special signal that Claude uses to indicate it has reached a natural conclusion. It is not visible text. When Claude serves a request through Google Cloud's Vertex AI, generating this token counts as a natural ending, one of three conditions that stop generation. The other two are reaching the max tokens limit and encountering a predefined stop sequence.